An institutional salesperson knows that clients will ask two things about a new price target: what could move the stock, and what could go wrong. The recommendation template in Step 6 of the initiating-coverage skill's Task 3 workflow, in anthropics/financial-services, covers both.

Key investment catalysts are listed with their timing and supporting points. One made-up entry is "International Expansion (H2 2025)", backed by entry into European markets and a potential $200M incremental revenue opportunity.

Key risks to the price target are split into downside and upside risks. Each carries a probability of low, medium or high and an estimated percentage impact. Among the example's downside items are Competitive Pressure (high probability, -15% impact) and Regulatory Risk (low probability, -25% impact). Its upside items are M&A Bid (low probability, +35% impact) and Beat-and-Raise (medium probability, +10% impact).